Lena writes Go services, and the container image she develops in has no JavaScript tooling. She wants to know what must be present before Anthropic's coding CLI can be added. The `claude-code` Dev Container Feature, a `devcontainer.json` component from the GitHub repository anthropics/devcontainer-features that installs the Claude Code CLI globally, requires Node.js and npm in the container. Its README gives three ways to meet that requirement. Lena can use a base container image that includes Node.js. She can add the Node.js feature to her `devcontainer.json`. She can also let the `claude-code` feature attempt to install Node.js automatically, which is best-effort. The second route looks like this:

```json
"features": {
    "ghcr.io/devcontainers/features/node:1": {},
    "ghcr.io/anthropics/devcontainer-features/claude-code:1": {}
}
```